**Q: I like the built-in toolset in Claude Managed Agents, but my GitHub assistant has no use for searching or fetching web pages. Can I switch off just those two in Go?**

Yes. The built-in agent toolset accepts per-tool settings through `Configs`, a slice of `anthropic.BetaManagedAgentsAgentToolConfigParamsUnion`. Add one element per tool and set `Enabled` to `anthropic.Bool(false)`. The following `Tools` entry for `client.Beta.Agents.New`, in the Go SDK's beta namespace, turns off web fetch and web search:

```go
{
    OfAgentToolset20260401: &anthropic.BetaManagedAgentsAgentToolset20260401Params{
        Configs: []anthropic.BetaManagedAgentsAgentToolConfigParamsUnion{
            {OfWebFetch: &anthropic.BetaManagedAgentsWebFetchToolConfigParams{Enabled: anthropic.Bool(false)}},
            {OfWebSearch: &anthropic.BetaManagedAgentsWebSearchToolConfigParams{Enabled: anthropic.Bool(false)}},
        },
    },
},
```

`OfWebFetch` addresses the web fetch tool and `OfWebSearch` the web search tool, each with its own params type.